**Our team is splitting up work for a self-hosted Claude Managed Agents deployment. What goes on our list, and what does Anthropic already handle?**

Anthropic secures the pieces it operates, in every environment: the integrity of sessions and the work queue, multitenant isolation, and agent-context minimization. Self-hosted sandboxes for Managed Agents (beta) use a shared responsibility model, so the rest goes on your list:

- building and hardening the sandbox image
- restricting network egress
- storing and rotating credentials
- isolating untrusted workloads from one another
- limiting the permissions that tools run with
- retaining, redacting or deleting logs and session content
- managing the local copies of memory stores that your worker creates

Anthropic's security boundary stops at the sandbox, which means that isolating tool executions from each other inside it is also yours.